The NIH/FDA clinical protocol template used by the clinical-trial-protocol skill in Anthropic's anthropics/healthcare repository says that Section 8.3, on adverse events, should be tailored to specific study characteristics. Its list, which is explicitly not exhaustive, includes an investigational new drug or investigational device, washout from a current medication regimen, use of placebo in a population with a diagnosed disease, the need to select an appropriate toxicity grading scale, and conduct at multiple sites that will require centralized safety oversight.